Covered Models, such as Claude Fable 5 and Claude Mythos 5, are Claude models that Anthropic has designated for additional safeguards, and the data retained from their use gets automated review by default. The review is carried out by automated safety systems designed to flag harmful content. The retained data consists of prompts and model completions, which are kept for at least 30 days by default.